**Q: I've been reading through the Smart Summary callbacks in Zoom's Windows SDK, and it looks like the SDK hands me the confirmation text but my app has to display it. Have I got that right?**

You have. In the Zoom Meeting SDK for Windows, `onSmartSummaryEnableActionCallback` covers the confirmation dialog for enabling Smart Summary and passes an `IMeetingEnableSmartSummaryActionHandler*`. The app reads the title from `GetTipTitle()` and the message from `GetTipString()`, both returned as `const zchar_t*`. It shows the tip in its UI and then calls `Confirm()` or `Cancel()`. The Zoom plugin's example in Anthropic's knowledge-work-plugins repository marks the display step with a comment:

```cpp
if (handler) {
    const zchar_t* title = handler->GetTipTitle();
    const zchar_t* tip = handler->GetTipString();
    // Show UI with tip, then:
    handler->Confirm();  // or handler->Cancel();
}
```